Does switching on request logging for Claude Platform on AWS expose more of your content to Anthropic or AWS? It does not. Enabling logs gives the two companies no access past what is necessary to bill you and to operate the service. The logging tool in question is AWS CloudTrail, and its configuration lives in your AWS account.